In the Python backend of a repair-estimate assistant sold to bike shops, a developer has started writing a wrapper that adds a custom HTTP header to every Claude call to mark which shop it serves.

The wrapper is unnecessary. The Claude SDKs and the `ant` CLI have a `user_profile_id` argument that attributes a request to a user profile, the `uprof_` record registered once for each end customer. Each SDK spells the argument in its own casing. In Python it looks like this:

```python
message = client.messages.create(
    model="claude-opus-5-6",
    max_tokens=16000,
    messages=[{"role": "user", "content": "Estimate a brake pad swap"}],
    user_profile_id=shop_profile_id,  # the shop's stored uprof_ ID
)
```

Over raw HTTP on the Claude API, the same ID travels in the `anthropic-user-profile-id` header. The argument belongs on every request for that shop, because a request with no profile isn't attributed to any customer.